**I filed one ticket called "history rewriting" for our preserved-thinking breaks. A teammate says that's too coarse. Why?**

Your teammate has a point. Preserved thinking on Claude API models such as Claude Fable 5.2 requires that the system prompt, tools and messages before a `thinking` block come back unchanged. In a harness that grew over time, it is usual for several separate edits to land on the same request.

When that happens, the unit of work is the attribution line, not the overall break pattern. An attribution line is one line of `prefix_diff.py` output for the pair of requests where the conversation first broke, and it describes one edit with one site in your code. Open a ticket per line, rank them, and fix each separately.